Returning a non-nil error from a tool's handler function in Go leads straight to a tool result marked `is_error: true`, and your code gets no opportunity to step in between that conversion and delivery to Claude. If a failed document search should be reported in your own words, catch the error within the handler and return an ordinary result holding that text. The workaround is needed because the Claude API's Go SDK tool runner, a beta feature that automates the tool-use loop, currently lacks support for intercepting tool errors.